"AI models on realistic cyber ranges" is an Anthropic article dated January 16, 2026. It reported that the Claude models current at that time could succeed at multistage attacks on networks with dozens of hosts. According to Anthropic, the models did this using only standard, open-source tools.